`good first issue` and `help wanted` are the labels to look for when choosing work on a Model Context Protocol (MCP) SDK or tool. A contributor can also open a new issue. When the change is larger than a small bug fix, the approach should be agreed in the issue before any code is written. How quickly issues are triaged depends on the SDK: each one has a tier, shown in the SDK list, and that tier sets its issue triage times.